**Keeping configuration when a Claude Code session is backgrounded**

A backgrounded worker that hits overload can drop to its fallback model and avoid a hard failure, because `--fallback-model` survives backgrounding. The forked worker also keeps bypass-permissions in its Shift+Tab cycle, since `--allow-dangerously-skip-permissions` carries over. Claude Code 2.1.143 made both hold for `←`-detach and for `/bg`. MCP servers and settings last across respawn as well: in that release `--mcp-config`, `--settings`, `--add-dir`, `--plugin-dir` and `--strict-mcp-config` became flags preserved by `/bg`.